**Keeping two cards on a Claude plan and choosing which one pays**

Anneke runs a small bakery and uses Claude Pro, bought on the web, for recipes and supplier emails. She wants to store her business card next to her personal one and pick which is billed, without retyping numbers each time she switches.

Settings > Billing handles this for web-purchased Pro, Max, and Ultra subscriptions. Clicking "Add payment method" saves another card. To make a saved card the default payment method, the one charged for renewals, she opens the three-dot menu (More actions) next to that card and chooses "Set as default".

Depending on the account, a saved card may be charged if the default card is declined, so Anneke should keep only cards in the list that she is willing to have used.